Volunteers at a community theatre upload rehearsal schedules as PDFs, and the site's Go backend holds each upload as raw bytes. The developer wants Claude to produce a short summary and is unsure how bytes in memory become part of a message.

PDF input on the Claude API handles this. With the Anthropic Go SDK, the bytes are base64-encoded first, then wrapped in `anthropic.Base64PDFSourceParam` and passed to `anthropic.NewDocumentBlock`. The document block and a text instruction travel together in one user message.

```go
b64 := base64.StdEncoding.EncodeToString(pdfBytes)

msg := anthropic.NewUserMessage(
    anthropic.NewDocumentBlock(anthropic.Base64PDFSourceParam{Data: b64}),
    anthropic.NewTextBlock("Summarize this document"),
)
```

The message then goes into the `Messages` field of `anthropic.MessageNewParams` for a `client.Messages.New` call, with a model id such as `"claude-opus-5-6"` for Claude Opus 5.6. `MediaType` and `Type` need no values, since the SDK sets them.